Status 429 with `error.type` `rate_limit_error` tells a caller of the Compliance API's Security posture endpoint that a rate limit is used up. The limit may be the one shared across the Compliance API or the lower one that belongs to this endpoint, and `error.message` says which. In both cases the client waits for `retry-after` before it sends the request again.